A developer making a repository health checker notices that one reply from Claude can contain two shell requests, say a file count and a text search. She is unsure whether to merge the outputs or send them one message at a time.

For the bash tool (`bash_20250124`), each request is a `tool_use` block, and each block gets its own `tool_result`, linked through `tool_use_id`. The results all travel together in the next `user` message. In Python, for commands run in order in the same session:

```python
tool_results = []
for content in response.content:
    if content.type == "tool_use" and content.name == "bash":
        result = run_tool_call(content.input)
        tool_results.append(
            {"type": "tool_result", "tool_use_id": content.id, "content": result}
        )

message = {"role": "user", "content": tool_results}
```

`run_tool_call` stands for her own function, which runs the command or restarts the shell and returns text.